**Q: I just installed the privacy-legal plugin from claude-for-legal. How do I start a regulation gap analysis? Do I need the whole statute in hand?**

No, a regulation name is enough to invoke the reg-gap-analysis skill:

```
/privacy-legal:reg-gap-analysis "Colorado Privacy Act"
```

If you have guidance or regulatory text, you can run the command and paste the text after it:

```
/privacy-legal:reg-gap-analysis
[paste guidance / reg text]
```

The skill's description also lists plain-language requests as triggers: "does [regulation] affect us", "gap analysis for [state privacy law]" and "compliance check against [reg]". The bracketed part stands for the regulation you care about. Pasting regulatory text is listed as a trigger as well.